A knitting-pattern app calls Claude from three places: a plain request, the SDK's streaming helper, and a small hand-written event reader. When a long pattern stops mid-row, only the hand-written reader saves the half-finished instructions as if they were final.

With Resumable Messages (beta, header `resumption-2026-10-08`), the unfinished block is reported according to the mode. A non-streamed response lists it, from its start, in the `incomplete_content` field. A stream doesn't fill that field. It flags the block on its closing event:

```sse
event: content_block_stop
data: {"type": "content_block_stop", "index": 1, "incomplete": true}
```

The SDK's streaming helpers act on this by moving the block from `content` to `incomplete_content`, which explains why that path behaved. The hand-written reader must watch for `"incomplete": true` and leave the flagged block out of `content` itself.